`theme` is an optional field of the `Icon` type in the Model Context Protocol (MCP) 2026-07-28 schema, declared as `theme?: "light" | "dark"`. The value `"light"` indicates that the icon is designed for use with a light background, and `"dark"` indicates that it is designed for use with a dark background. If the field is not provided, the client should assume the icon can be used with any theme.

```json
{
  "src": "https://example.com/icon.png",
  "theme": "light"
}
```